**Q: My old requests never mention thinking at all. If I just change the model to Claude Opus 5, is it off like I'd expect?**

No. Claude Opus 5 launched on July 24, 2026, with thinking on by default, so a request that says nothing about it runs with thinking enabled. Turning it off takes an explicit setting:

```
thinking: {"type": "disabled"}
```

Check your effort level before adding that line. Effort is the setting that steers the model, and Claude Opus 5 allows thinking to be disabled only at effort `high` or below. Sending the disabled setting together with `xhigh` or `max` returns a 400 error. That rule was a breaking change from Claude Opus 4.8, so code ported from that model needs either a lower effort level or thinking left on.